**`tool_not_found` in an MCP Inspector load scenario**

`tool_not_found` is the error for a `--load-scenario` step that names a missing tool. The MCP Inspector checks tools up front and exits `5` before the clock starts. Resources and prompts get no such check, because a server may serve URIs or prompts that it doesn't list. A bad URI or prompt name therefore shows up in the summary as that step's `errors`.